Standard accounts and enterprise customers pay for the Claude API under different options. A standard account pays with a major credit card, and its payment methods are managed on the Billing page of the Claude Console (`platform.claude.com/spending/billing`). An enterprise customer can arrange invoicing, and it can also arrange other payment methods. In both cases, payments are made in USD.